**I assumed I could copy a `system.message` from my scheduled deployment's `initial_events` into a session create call. Same field name, same rules, right?**

The rules differ. On a Claude Managed Agents session, `initial_events` is the list of events sent at creation, and it accepts exactly two event types: `user.message` and `user.define_outcome`. It can hold at most 50 events. A scheduled deployment's `initial_events` accepts `system.message`, but a session's does not. Remove that event before reusing the list, because one failing event causes the whole create request to be rejected and no session is made. A system prompt is normally set with the `system` field on the agent object, and a session can override it for itself with the `agent_with_overrides` form of its `agent` field.